**Q: Org owner on Claude Enterprise. How do I add Medidata for my team?**

On the Claude Team and Enterprise plans, an Organization Owner adds the Medidata connector from the admin area:

1. Navigate to **Admin settings > Connectors**.
2. Click **Browse connectors**.
3. Click **Medidata**.
4. Click **Add to your team**.

The steps are the same on both plans. They differ from the procedure for individual Claude users, who go to Settings > Connectors, find Medidata, click Connect, and follow the authentication instructions. The Medidata connector is a remote connector that links Claude to Medidata platform data for two use cases, Site Ranking and Platform Help.